**The `aws`, `azure` and `gcp` providers of a federated actor**

In Claude Compliance API activity records (`GET /v1/compliance/activities`), a `federated_actor` is an external identity asserted by a trusted provider. When its `provider` object has type `aws`, `azure` or `gcp`, the asserting party is the cloud account the organization is bound to. The `aws` variant holds `account_id` for the AWS account and `signed_principal`, the AWS-signed ARN of the IAM principal that requested the token. The `azure` variant holds `subscription_id` for the Azure subscription. The `gcp` variant holds `project_number` for the GCP project.